`->beta->messages->batches` gives PHP code access to Claude message batches with beta features. A message batch is a group of Claude API requests submitted together, each labeled with a `customID`. The beta namespace of the Claude PHP SDK reuses the names found under `->messages->batches`, and two of its methods, `create()` and `resultsStream()`, accept a named `betas:` argument.

```php
$batch = $client->beta->messages->batches->create(requests: $requests, betas: $betas);

// once processingStatus === 'ended':
$results = $client->beta->messages->batches->resultsStream($batch->id, betas: $betas);
```

In this example, `$requests` holds the request entries and `$betas` holds the betas being passed.